A librarian is testing a search assistant on queries, some of which correctly return nothing. One candidate model scores suspiciously well on exactly those queries.

The eval-audit-and-sweep skill from Anthropic's "Picking the Right Model" workshop describes this trap in its audit checklist. The harness (the code that runs each trial) and the grader must distinguish two things. One is a model asserting a negative, such as "no matching records found". The other is a model failing to produce an answer: an empty response, a crash, a truncated stream or an unparseable output.

If both land on the same label, an infra failure masquerades as a substantive claim. A model that errors out on every input can then score identically to one that analysed each case and correctly found nothing. The checklist says to look for this especially in detection, classification and retrieval evals where "none" is a valid answer.